An engineering manager's team wants to help start a Model Context Protocol (MCP) effort around a shared deliverable, but nobody involved belongs to MCP's official leadership. He assumes this blocks them, and he is also unsure who would keep the effort on track.

It does not block them. In an MCP Working Group, as defined by SEP-1302 (created 2025-08-05, Final, kept as a historical record), two roles are responsible for organizing the group so that it meets expectations. The Facilitator is an informal role that shepherds the group or speaks for it. The Maintainer is an official representative from the MCP steering group, and not every group is required to have one.

His engineers can therefore name one or more Facilitators on the creation template and leave the optional Maintainer field empty.